**`events FILE` works on one organization at a time**

`axt-verify events FILE` verifies held Access Transparency events against the transparency log (beta) of the single organization given by `--org`. Any event whose `organization_uuid` differs from that value fails, and the exit status is `1`. A parent organization with an export spanning several child organizations therefore divides it by organization and checks each part with the matching `--org`. Rows of other activity types need no cleanup, because the command skips them without failing them.